Requests to a workspace don't stop at once when Anthropic loses the ability to write Sealed Safety Data (encrypted prompts, responses, and model reasoning) to the customer's own Amazon S3 or Google Cloud Storage bucket. They continue to work for up to 24 hours, and refusals from Anthropic become possible once that time has passed. In Enterprise Frontier Safeguards, a beta feature, this window is called the grace period.